Sticky notes on a developer's monitor list what he wants to vary when scoring a Claude-powered interview-question generator: which prompt version, which model, how many repeats, and how long one case may take.

The eval runner `runner-scaffold.mjs` from the Claude API skill has a command-line flag for each: `--variant`, `--model`, `--reps` and `--timeout-s`. His laptop has `bun` and not `node`, which is fine, because the script runs with whichever of the two is on PATH:

```bash
bun runner-scaffold.mjs --variant v1 --model <model-id> --reps 3 --timeout-s 90
```

Variant directories must be named exactly `baseline` or `v<N>`, since the report builder ignores any other name. Before the first scoring run, he has to run the script once himself with `--approve-harness`; until then it exits with code 2.